**Two GCP options in Claude Tag's custom connector credential list, both with a service account key. What's the difference?**

They target different kinds of endpoints. **GCP access token (with Service Account Key)** is for Google Cloud APIs, and the proxy exchanges your service account key for an access token. **GCP IAP (with Service Account Key)** is for Google Cloud services that sit behind Identity-Aware Proxy (IAP).

So choose the access token type to call a Google Cloud API and the IAP type to reach a service behind IAP. One warning applies to the access token type: if that Claude Tag connector covers Cloud Storage, signed URLs and downloads of large Go modules can fail.